**Troubleshooting: a scheduled deployment appears twice after `ant apply` runs in CI**

*Symptom.* A CI job uses `ant apply` (the `ant` CLI command, version 1.30.0 or later, that syncs Claude API resources with files) and a scheduled deployment in Claude Managed Agents now exists in duplicate.

*Cause.* `ant apply` records the ID of every resource it creates in `claude-lock.json`, the lockfile. When a run's lockfile fails to reach the default branch, the following run creates the new resources a second time, and scheduled deployments are among them. In the case where the first run also updated a resource, the following run refuses to apply. On GitHub, this happens when rules block direct pushes to the default branch.

*What you can do with the deployments.* Each scheduled deployment has a run history, which is the place to look at its runs. Scheduled deployments can also be paused, so you can pause the unwanted one while you repair the pipeline.

*Fixing the pipeline.* The workflow must be able to push the lockfile. Add a GitHub App to the ruleset's bypass list, then set `token` in the `actions/checkout` step to that app's installation token. Commit `claude-lock.json` at the end of the job even if the apply step failed partway, because a partial apply still records what it created.

*Checking the result.* The `ant` CLI is built to support scripting and automation, and it can be used from Claude Code too. To inspect what the next run would do, print the plan without changing anything:

```bash
ant apply --dry-run .
```

This command exits 0 even when the plan is blocked, so read its output.